**An occasional overload error on a filtered profile list**

Hana is on call for an online game studio's operations dashboard. One panel shows restricted user profiles from the Claude API, and this morning it failed with `overloaded_error`. The same request succeeded yesterday, and nobody has changed the code.

The panel calls the beta List User Profiles endpoint, `GET /v1/user_profiles`, with the `enforcement_status[]` query parameter, which limits results to profiles with the chosen `enforcement_status`. A request that uses this filter fails with `overloaded_error` when a profile's enforcement actions cannot be read for the moment.

Because the condition is momentary, Hana makes the panel try again later and show "temporarily unavailable" in place of an empty list. She handles it separately from `invalid_request_error`, which the same filter produces under the `user-profiles-2026-09-04` and earlier beta headers and which points to the request itself.